**Q: `served_version_id` vs `latest_version_id` in the Plugins API: which one are our people actually getting?**

Members get `served_version_id`. On a Plugin object, that field identifies the version claude.ai serves to members, while `latest_version_id` identifies the newest version, for example `pluginver_01KaZmQpRsTuVwXyZ2b4c6d8`.

The two IDs differ for as long as the newest version is not the served one. One case is a version that was saved in claude.ai and is waiting for its content scan: it is the newest version, but members are still served another one. To confirm that a release has gone out, compare the two fields instead of looking at `latest_version_id` alone. The Plugins API is available to Claude Enterprise organizations only.